**On busy days our hourly Compliance API poll seems to come up short. We make one request per window and move on. What are we skipping?**

Check `has_more` in the Activity Feed response. When it is `true`, the window might hold more than one page of activities (a page is at most 5,000), and a single request may not have covered it.

Anthropic's Compliance API gives you two remedies. You can page within the window: repeat the request with the response's `last_id` passed as `after_id`, and continue until `has_more` is `false`. Or you can choose a smaller time window by bringing `created_at.gte` and `created_at.lt` closer together. Treat `last_id` as an opaque cursor and send it back without parsing it.